**Q: I edited two things on my Claude profile yesterday. Visitors still see the old version of one, and my slide deck disappeared entirely. What's happening?**

Edits don't reach your profile on their own. After you change an artifact that's on a Claude profile (in beta on Ultra plans), open Share and click "Update to latest version." The update goes through the same safety and policy check as a newly added artifact, and people keep seeing the earlier version until it passes.

Your deck follows a different rule. Artifacts made from a template, like decks and designs, come off the profile once changed, and they stay off until you update them and the update passes. Pro, Max, and Free plans can't update profile artifacts.